**Worked example: skills and MCP servers of recent agents on Claude Platform on AWS**

A team runs Managed Agents (beta) on Claude Platform on AWS and wants to know which skills and MCP servers its March 2026 agents use.

The starting point is the List Agents request. On this platform curl signs it with AWS SigV4, using the access key pair, and sends the session token and the workspace ID as headers:

```bash
curl https://aws-external-anthropic.$AWS_REGION.api.aws/v1/agents \
    -H 'anthropic-version: 2026-10-21' \
    -H 'anthropic-beta: managed-agents-2026-04-01' \
    --aws-sigv4 "aws:amz:$AWS_REGION:aws-external-anthropic" \
    --user "$AWS_ACCESS_KEY_ID:$AWS_SECRET_ACCESS_KEY" \
    -H "x-amz-security-token: $AWS_SESSION_TOKEN" \
    -H "anthropic-workspace-id: $ANTHROPIC_AWS_WORKSPACE_ID"
```

Next, the team restricts the month with the endpoint's two optional date-time query parameters. It sets `created_at[gte]` to `2026-03-01T00:00:00Z` and `created_at[lte]` to `2026-03-31T23:59:59Z`. Each bound includes its own instant, so an upper bound of `2026-04-01T00:00:00Z` would also match an agent created at that first moment of April.

An agent created at `2026-03-15T10:00:00Z`, like the one in the endpoint's example response, falls inside the window. The relevant parts of that agent look like this:

```json
{
  "mcp_servers": [
    {"name": "example-mcp", "type": "url",
     "url": "https://example-server.modelcontextprotocol.io/sse"}
  ],
  "skills": [
    {"skill_id": "xlsx", "type": "anthropic", "version": "1"},
    {"skill_id": "skill_011CZkZFNu9hAbo3jZPRgTmx", "type": "custom", "version": "2"}
  ]
}
```

The `type` field separates the two skills. `xlsx` is an Anthropic skill at version `"1"`, and the `skill_`-prefixed ID is a custom skill at version `"2"`. The single MCP server has the type `url` and is identified by its `name` and `url`.